**Q: First plugin here! The hosted MCP server I want uses OAuth sign-in. A friend says I don't have to write any login handling and the config is basically a type and a URL. Really?**

Your friend is correct, according to the mcp-integration skill in the plugin-dev plugin for Claude Code. For MCP (Model Context Protocol) servers reached over SSE (Server-Sent Events) or HTTP, Claude Code handles OAuth automatically. The skill's example configuration has just two fields:

```json
{
  "type": "sse",
  "url": "https://mcp.example.com/sse"
}
```

The first time the server is used, the user authenticates in the browser. The skill states that no additional configuration is needed beyond this.